On Monday morning, Hannah, who builds internal tools for a logistics firm, restarts her tunnel to her laptop and notices that its address differs from the one she registered for her Zoom App on Friday.

She is on the free tier of ngrok, the tool that gives her local server an HTTPS address. The Debugging Guide in the Zoom plugin for Claude (in Anthropic's `knowledge-work-plugins` repository) warns that free ngrok URLs change on every restart. Each time, she must update four places in Zoom Marketplace:

1. Home URL: `https://xxxxx.ngrok.io`
2. Redirect URL: `https://xxxxx.ngrok.io/auth`
3. OAuth Allow List: `https://xxxxx.ngrok.io`
4. Domain Allow List: `xxxxx.ngrok.io`

Here `xxxxx` stands for the new subdomain. The Redirect URL is the only entry that ends in `/auth`, and the Domain Allow List is the only entry written with no protocol.